Rather than relying on each person who creates a workspace to pick the right controls, a Claude Platform organization can select those settings once for all new workspaces. Doing so is optional when setting up Enterprise Frontier Safeguards, which is in beta. Go to the Data retention page in the Claude Console and choose **Organization** at the top of it. The item that sets or changes this organization-wide rule is **Policy for new workspaces**.